**A customer says the organization they want to pay from isn't offered on the Linked billing approval page. Did my app filter it out?**

Start by asking which Claude account they signed in with. In Linked billing (a Claude Platform beta), the approval page lists only the organizations of the signed-in Claude account, so an organization outside that account won't be offered.

On that page, the customer signs in to Claude if needed, selects the organization to link, and approves. The selection decides who is billed: whichever organization the customer picks is the one that pays. Tell them not to settle for a different organization just because it's in the list. They should go through approval with an account that includes the organization meant to pay.